**Is `WithOptions` only for the top-level client?**

*I believed you had to go back to the root `AnthropicClient` to tweak settings in the Anthropic C# SDK. Some of my classes only hold a service object. Am I stuck?*

You aren't. `WithOptions` can be called on any client or on any service, so those classes can use it on the object they already have. Its job is temporary configuration: you get modified settings for the calls made through it, and the same connection and thread pools are reused underneath. The object you called it on is not affected, so other code sharing that client or service keeps its original configuration. On a client, with `parameters` as a `MessageCreateParams`, it looks like this:

```csharp
var message = await client
    .WithOptions(options => options with { Timeout = TimeSpan.FromSeconds(42) })
    .Messages.Create(parameters);
```